**I don't recognize one of the certificates on our research preview MCP tunnel and I'm itching to revoke it. We never upgraded to 3.0.0. Go ahead?**

Leave it in place for now. In Claude Enterprise, when a research preview tunnel's page says "Use connect tokens for this tunnel" or shows a **Beta token**, and you have to check a tunnel that runs a release before 3.0.0, ask your Anthropic account team for the check. Revoke no certificate until then, including one that looks wrong to you.

A mistaken revoke is costly: when a certificate authority (CA) is revoked, requests fail immediately on any install that still uses it, until an Owner adds it again or you replace it.